A third-grade teacher wants students to split the distance from 0 to 1 into fourths on their own. If the printed line already has marks along it, the thinking is done for them.

The `number_line` block in the `k12-lesson-plan-creation` skill's `lesson.json` (the lesson content file in the GitHub repository anthropics/k12-teacher-skills) draws a number line from `min`, `max`, `ticks` and optional `marks`. The `ticks` value decides her case. Leaving it out defaults to 10 evenly spaced segments, which would hand students tenths. Setting `ticks: 0` draws a bare line with only the `min` and `max` end labels and no tick marks, for students to partition themselves.

```json
{"type": "number_line", "min": 0, "max": 1, "ticks": 0}
```

On her worksheet, that block prints a line labeled 0 at one end and 1 at the other, with nothing between.